To obtain a copy of Anthropic's compliance documentation, a person submits a request through Anthropic's Trust Portal. A customer of Claude for Work or the Anthropic API who wants to learn more about credentials such as ISO 27001:2022 or SOC 2 Type I & Type II goes to the same place, since the Trust Portal also provides further information on the credentials Anthropic maintains for its commercial products.